Sites is group 6 of the ten groups in the Claude for Manufacturing onboarding interview. It is placed there rather than last because three other groups are site-scoped, meaning their answers can vary by plant: time configuration (group 4), vocabulary (group 5) and the capability profile (group 7). The `onboarding` skill instructs Claude to ask whether there is more than one plant before it captures anything that differs between plants.